**Worked example: a sales plugin for Cowork**

A plugin in Anthropic's Cowork is a bundle of skills, connectors, slash commands, and sub-agents that specializes Claude. According to Anthropic, plugins work for any use case but are especially powerful for tailoring Claude to specific job functions like sales, legal, and financial analysis. Sales is the case Anthropic chose to illustrate.

*The connections.* In Anthropic's example, the plugin could connect Claude to the company's CRM (customer relationship management system) and to its knowledge base.

*The process.* The same plugin could teach Claude the company's sales process.

*The commands.* It could give the team commands for everything from prospect research to call follow-ups.

*The upkeep.* The user defines what goes in the plugin once. From then on, Claude pulls from that context whenever it is relevant.

A team does not have to begin with an empty plugin. Anthropic's open-source Sales plugin researches prospects, preps deals, and follows the user's sales process. The other two job functions that Anthropic singled out have open-source counterparts as well: Finance analyzes financials, builds models, and tracks key metrics, while Legal reviews documents, flags risks, and tracks compliance. A further plugin, Data, queries, visualizes, and interprets datasets.

Anthropic describes what happens when this pattern spreads past one department. As a team builds and shares plugins, it says, Claude becomes a cross-functional expert, because the shared context gets baked into every relevant interaction. The company adds that leaders and admins can then spend less time enforcing processes and more time improving them.